**What do legal teams do with Claude's 1M context window?**

Two customers quoted in Anthropic's announcement of 1M context for Claude Opus 4.6 and Sonnet 4.6 described legal work on long documents. Eve said it defaults to 1M context "because plaintiff attorneys' hardest problems demand it," citing cross-referencing a 400-page deposition transcript and surfacing key connections across an entire case file. Another customer said an in-house lawyer can bring five turns of a 100-page partnership agreement into one session "and finally see the full arc of a negotiation," without toggling between versions or losing track of what changed three rounds ago. Both are the customers' own descriptions.